Sam staffs an IT help desk and gets a ticket: VS Code on a Windows machine says `Could not locate the Claude CLI on PATH`. He needs to know whether Claude Code is really missing from PATH or whether VS Code just can't see it.

One command separates the cases. In a new PowerShell window outside VS Code, he runs:

```powershell
where.exe claude
```

If no path prints, the Claude Code CLI isn't on PATH, and its install directory has to be added. If a path does print, the entry comes either from the PowerShell profile, which the Claude Code VS Code extension doesn't run, or from a PATH change VS Code hasn't picked up yet. Sam then sets the entry as a user or system environment variable and restarts VS Code.